Browsing the model names defined in Anthropic's Go SDK can steer a developer toward an older Claude model without any warning. The list that a given release defines may stop at the previous generation, because it is updated later than models launch. The sound order is to decide on the model first and then pass its string id, for example `"claude-haiku-5-5"`. The SDK release notes are the place to confirm whether a current model has gained a typed name among the `anthropic.ModelClaude*` constants.